**How do I make the MCP tunnel proxy trust my identity provider's HTTPS certificate? This is for OAuth sign-in in Claude Enterprise.**

It depends on which certificate authority (CA) is behind the `https://` route. For a public CA, or one that you added to the proxy's image, turn on system CAs:

```yaml
upstream:
  tls:
    include_system_cas: true
```

For any other private CA, set `upstream.tls.ca_file` to a bundle that holds it, and mount the bundle in the proxy's container. Keep the CAs already in the bundle, because all routes share these settings.

Make the change under `gateway.config` in your chart values, or in `config/mcp-proxy.yaml` on Docker Compose, reusing any existing `upstream` key.